The current-results endpoint for Security posture, part of the Compliance API, gives a point-in-time answer: the result of a control at the moment of the request. A control is one recommended setting or practice, such as single sign-on. The endpoint is meant for reporting across the organizations under a parent organization, and each call reads one organization. No history comes back in the response. What changed earlier, when, and by whom is found in the Activity Feed.